# Briefing for Accountants: What a tax-season-organizer Estimate Leaves to You

**Subject:** Quarterly estimated tax figures prepared with the tax-season-organizer skill, part of Anthropic's small-business plugin (GitHub repository anthropics/knowledge-work-plugins).

**Items left out of the number.** The skill's quarterly estimate does not account for any of the following:

- State and local income taxes
- The QBI (qualified business income) deduction, Section 199A
- The home office deduction
- Vehicle deductions
- Depreciation / Section 179
- Retirement contributions (SEP-IRA, Solo 401k)
- The health insurance deduction for the self-employed
- Prior-year net operating loss carryforward

**Why the list should accompany every estimate.** The skill instructs Claude to print these exclusions in every output. Its stated reason is that they can meaningfully reduce the final number, so they are flagged for the accountant to apply.

**Two items that carry a note on size.** The skill's calculation-assumptions reference comments on the effect of two exclusions. It says the QBI deduction can cut federal tax by up to 20%, and it says SEP-IRA or Solo 401k contributions can significantly lower the base on which self-employment tax is calculated. Both remain outside the estimate.

**A figure to confirm.** Each output should also mention the safe harbor rule, which sets the minimum total of estimated payments needed to avoid underpayment penalties. The skill tells Claude always to include that note, and it assigns confirmation of the client's prior-year tax figures to the accountant.

**Tax year.** Every rate, bracket, wage base and due date in the reference is a 2025 figure. For any other year, Claude is told to say so in the output rather than reuse the figures quietly or invent replacements.